**Q: If Claude Code won't delete a background session because of unpushed commits, I have to push them or remove the worktree by hand, right?**

Only on versions before v2.1.260. Those builds said just `worktree has commits that are not pushed anywhere`, refused a repeated delete the same way, and left you to push the commits or remove the worktree manually.

Claude Code v2.1.260 changed this for background sessions, which you manage in agent view (`claude agents`, a research preview). The refusal began naming the worktree's branch and how many commits were unpushed, and deleting the session again started going through.

Be careful with that second delete: it discards the worktree and its commits. If you want to keep the work, push the named branch before you delete again.